**Practice problems with solutions: scale and advice in Claude Managed Agents**

**Problem 1.** An analyst needs an agent to compare several hundred product manuals. Which Claude Managed Agents feature is meant for work of this size?

*Solution.* Dynamic workflows fit. They are offered for jobs on the order of hundreds of documents or many sources, and the agent handles them by running many agents in phases. One execution is called a workflow run.

**Problem 2.** The run from Problem 1 finishes, but slowly, and the comparisons are thin. A colleague proposes rewriting the system prompt right away. What should come first?

*Solution.* The team should read the workflow that the agent wrote and change nothing until it has done so. The same order applies whether the aim is a faster run, a better run or a cheaper one.

**Problem 3.** An advisor is something that a session can consult mid-turn. Find two faults in this fragment of an agent definition, where `...` stands for other settings:

```
advisor: {type: "enabled"},
multiagent: {...}
```

*Solution.* The `advisor` key sits beside `multiagent` when it should be nested inside it, and the `model` field is missing. The corrected entry, written within `multiagent`, has this shape:

```
advisor: {type: "enabled", model}
```

**Problem 4.** A developer building a viewer for sessions assumes that everything from the advisor arrives as plaintext. Is the assumption safe?

*Solution.* It is not. The advisor feature works with consultation threads, and delivery from the advisor is either plaintext or redacted, so the viewer should allow for both forms.